# Timeline: the launch and early growth of Windsurf

Windsurf is an AI coding platform that pairs an IDE (Integrated Development Environment) with Cascade, an AI coding agent, and it uses Claude to power both. The sequence below follows Anthropic's customer case study on the company, which measures time from launch and attributes the early adoption to integrating Claude.

**Within two days of launch.** Windsurf reached 10,000 users.

**By the end of week two.** The user count had climbed into the hundreds of thousands.

**As usage data came in.** The company learned that people were staying. "At first, we were afraid people would try this out as a novelty or demo, but after looking at the data, we are seeing very high retention numbers and users keep returning daily," Windsurf said. Some users went further and abandoned their existing IDEs to work in Windsurf full-time. The company had not expected that shift so soon. "We hoped to get there someday, but perhaps not on day two," said Anshul Ramachandran of Windsurf.

**After launch.** Windsurf kept adding Claude capabilities to the platform and to Cascade. The case study gives two examples: accepting image inputs and using Claude's multimodal features.

**At the time of the case study.** Windsurf was described as having 800,000+ active users and 1,000+ enterprise customers. With Claude, it processed over 100M tokens per minute.